Priya manages operations at a design agency and wants her company on Claude's Enterprise plan this week, without scheduling calls. Her counterpart at a large manufacturer, Tom, wants the opposite: someone at Anthropic to talk through options and support the account.

Both routes exist. The Claude Enterprise plan is sold as self-serve or as sales-assisted. Priya can buy self-serve directly online at claude.ai/create/enterprise, with no sales involvement. Tom can contact Anthropic's Sales team at claude.com/contact-sales for a sales-assisted plan, which offers advanced options and dedicated support.

The two routes carry the same features and the same seat pricing. They differ in purchasing and payment: self-serve has a 20-seat minimum and accepts USD only, while sales-assisted has a 50-seat minimum and supports invoicing and multiple currencies.